Delegation, one of the four Ds in the 4D framework (with Description, Discernment and Diligence), has a specific meaning when Claude Academy's AI Fluency for Educators course applies it to creating teaching materials. It means understanding what materials you need and why you need them, drawing on your problem awareness and your platform understanding. The course adds that no single approach covers everything: different materials require different delegation strategies.